A team at a logistics firm is building an agent that plans warehouse reorganizations over hundreds of steps. They assume the job calls for the most specialized model they can get, and they are unsure where to begin.

Anthropic's guidance is to begin with the latest Claude Opus model, which suits most workloads. The team should run its evals (test tasks with known good outcomes) on that model and raise the effort setting if results fall short. Only when a Claude Opus model at higher effort still misses their requirements is it time to move to Claude Fable 5.2.

Claude Fable 5.2 is designed for demanding reasoning and long-horizon agentic work, the category that a long planning agent can fall into. To select it on the Claude API, the team uses the model ID `claude-fable-5-2`.